The Configuration Interaction Audit in the Claude Security plugin for Claude Code covers options read at runtime from a configuration file or CLI flags. Where something else writes the same internal variable, such as an environment variable or a runtime command, Claude records it as a precedence source for that variable. The list of options is built from parser ground truth: option registries, config-file parsers and CLI flag tables. Documentation supplies claims about intent and is never used as the inventory.